A game studio's internal form asks producers to paste a claude.ai project link so that spend can be charged to the right title. Their projects are the kind where Claude coordinates related work in one ongoing conversation.

Those are projects in the new projects experience, and their IDs start with `chan_`. Anyone who can open such a project can copy the ID from its claude.ai URL: the part after `/project/` and before any question mark. Claude Enterprise project tags, the labels that reports group spend by, accept it in the same position as a classic project's `claude_proj_` ID. With the beta Admin API in the Python SDK, where `chan_id` holds the copied ID:

```python
client = anthropic.Anthropic()

project_tags = client.beta.organization.apps.projects.tags.update(
    chan_id,
    tags={"cost_code": "CC-4410"},
)
```

Here `cost_code` is the tag key's name and `CC-4410` its value.